Every attempt was answered by the model being measured, with no fallback model stepping in to respond instead, and the model being measured was a pre-release build. Those two conditions describe how Anthropic benchmarked Claude Sonnet 5.5 on September 24, 2026, for its cost-optimization measurements on Claude Platform. A developer quoting results from those runs should keep the pre-release condition attached to them.